With `ant apply`, the `ant` CLI creates and updates Claude API resources from files stored in your repository. It handles six kinds of resource: agents, environments, skills, memory stores, deployments, and vaults. Since the definitions sit in the repository, a change to one of them goes through the same review as a change to your code. The command is present in CLI version 1.30.0 and later.

```bash
ant apply agents/summarizer.md
```